# Decision guide: Managed Agents, the advisor tool and the `ant` CLI

Three Claude Platform launches from April 2026 matter to teams that build agents. Each answers a different need.

**You want a managed place for the agent to run.** Choose Claude Managed Agents, which launched in beta on April 8, 2026. It is a fully managed agent harness for running Claude as an autonomous agent. It supplies secure sandboxing, built-in tools and streaming over server-sent events. Through the API you create agents, configure containers and run sessions. At launch, every endpoint required the beta header `managed-agents-2026-04-01`.

**You want stronger results on long tasks while most tokens come from a faster model.** Choose the advisor tool, launched in beta on April 9, 2026. It uses two models. The executor is the faster one and generates most of the output. The advisor is a higher-intelligence model that offers strategic guidance in the middle of generation. Long-horizon agentic workloads come close to the quality of running the advisor alone, and the bulk of token generation is priced at executor-model rates. Requests include the beta header `advisor-tool-2026-03-01`.

**You want to work from a terminal or keep resources versioned.** Choose the `ant` CLI, a command-line client for the Claude API released on April 8, 2026. It makes interaction with the API faster, integrates natively with Claude Code and lets you version API resources in YAML files.

| Need | Choice | Beta header at launch |
|---|---|---|
| Sandboxed, managed agent sessions | Claude Managed Agents | `managed-agents-2026-04-01` |
| Near-advisor quality, mostly at executor rates | Advisor tool | `advisor-tool-2026-03-01` |

The two header values are not interchangeable: each names its own feature.